Jonah, a parent in his second year of law school, has twenty minutes left tonight after practicing for Evidence. He needs to know where to spend them.

The post-drill summary of the `cold-call-prep` skill, in the Law Student plugin of Anthropic's claude-for-legal repository, includes two sections for this:

```markdown
## Before class tomorrow:
- [specific thing to re-check — facts they got wrong, rule they couldn't state]

## Questions likely to come up in class:
- [top 3 of the 10 — the ones the professor is most likely to lead with]
```

Under "Before class tomorrow," Claude lists specific things to re-check, such as facts Jonah got wrong or a rule he couldn't state. Under "Questions likely to come up in class," it gives the top 3 questions the professor is most likely to lead with.